"The names match, so there's nothing to override," wrote a developer on a fitness-coaching app in a review comment. Her team hosts its own agent server on Google Cloud, and its account refers to a freshly released Claude model by the same ID that the Claude API uses.

The matching names don't remove the step. On self-hosted Claude Managed Agents with `inference.provider` set to `vertex` (Claude Models on Google Cloud (Google managed)) or `foundry` (Microsoft Foundry), a model newer than the server's release has to be added to the `model_id_overrides` setting. When the account uses the Claude API ID, that ID is mapped to itself, so the same string appears on both sides of the mapping.

Her team keeps the line that looked redundant, merges the change, and restarts the servers so that the new setting is read.